**Q: I'm new to Zoom's APIs and want to invite guests to our office, then change or cancel those invites. What do I call?**

Look at the Visitor Management tag of the Zoom Rooms API. The inventory in the partner-built Zoom plugin (`rooms.md`, repository anthropics/knowledge-work-plugins) lists these invitation operations, relative to `https://api.zoom.us/v2`:

```
GET    /visitor/invitation                   invitationList
POST   /visitor/invitation                   createInvitation
GET    /visitor/invitation/{invitationId}    getInvitation
PATCH  /visitor/invitation/{invitationId}    updateInvitation
DELETE /visitor/invitation/{invitationId}    deleteInvitation
```

The POST sends an invitation, while the GET on the same path returns a list of visitors by location. With an invitation's ID, GET returns its details, PATCH updates it and DELETE removes it. The name beside each path is the operation ID.